**How to set up a CLAUDE.md for a team repository**

CLAUDE.md is a file that Claude Code reads at the start of every session to get the context a new joiner would need. Anthropic's AI-native SDLC playbook (Louis Claxton, August 21, 2026) recommends these steps.

1. Run `/init` in the repo. Claude generates a starting CLAUDE.md from what it finds there.
2. Trim the result to what a new joiner needs on day one. Keep the build, test and lint commands, the conventions that matter, and the things Claude keeps getting wrong.
3. Commit the file to git at the repo root. The whole team then shares one version, and changes are reviewed like code.
4. Follow the working rule: once Claude has made a mistake twice, the correction goes into CLAUDE.md.
5. Hold the file to less than a page. Claude reads all of it when a session starts, so stale content takes up context for no benefit.

An excerpt from the playbook's example for a payments service:

```
## Commands
- Build: make build
- Test: make test (unit), make itest (integration, needs docker)
- Lint: make lint (runs in CI; fix before pushing)

## Things Claude gets wrong
- Do not bump dependency versions; the platform team owns them.
- The legacy v1/ package is frozen; changes go in v2/.
```

Version control makes the agent's instructions reviewable and auditable. Git history logs each change, and code owners approve changes in PR review.

Two measures show whether the file works. The leading indicator is how often Claude repeats a mistake that CLAUDE.md should have caught, with corrections tracked in git history. The lagging indicator is a new team member's time to first merged PR, read from PR history.